**Asked to sign in again to an MCP server with the same name**

Authenticating a Model Context Protocol (MCP) server in one project doesn't cover another project where a different definition of that name loads, because Claude Code keeps OAuth sign-ins per endpoint. This arises when the name exists in several scopes with differing endpoints. Both `/mcp` and `claude mcp list` warn about the conflict and list each scope's endpoint with any `${VAR}` text intact, so resolved secrets stay hidden. Decide which endpoint to keep, then delete each other definition with `claude mcp remove <name> --scope <scope>`.